Knowing the first move for the next session, along with what remains unfinished, which threads are live and what the day log holds, is the purpose of one command in the Unpaid Intern plugin. The Claude marketplace listing summarizes it as "Day log, live threads, unfinished work, first move next session" and names it `/close`.